**Q: I remember raw responses in the Anthropic Python SDK being one big feature drop. A colleague says it came in pieces. Who's right?**

Your colleague is. The client in the Anthropic Python SDK (anthropic-sdk-python) gained these response-handling abilities over three separate releases. Version 0.6.0, released on 2023-11-08, added support for accessing raw response objects. Streaming of raw responses followed in version 0.10.0 on 2024-01-18. Support for parsing custom response types came last of the three, in version 0.13.0 on 2024-01-30. This matters when you read code pinned to an old version: a project on 0.8.0, for example, could access raw response objects, but it predated both raw response streaming and custom response type parsing.